Customers send Lucia, who maintains a small booking app, long and rambling descriptions of things that broke. She would like a button in Anthropic's email-agent demo, from the claude-agent-sdk-demos repository, that reads one of these messages, makes sense of it and then does something with the result.

The demo's action-creator skill calls this the AI-powered email processing pattern. The action, code that runs when a chat button is clicked, first fetches the message with `context.emailAPI.getEmailById(emailId)`. It then passes the text to `context.callAgent({ prompt, maxTokens })` for analysis, acts on what comes back, for example with `context.sendEmail`, and returns a summary.

```typescript
const email = await context.emailAPI.getEmailById(emailId);
const analysis = await context.callAgent({
  prompt: `Analyze this bug report: ${email.body}...`,
  maxTokens: 1000
});
await context.sendEmail({ to: "engineering@company.com", ... });
```

The email's text reaches the analysis because `email.body` is placed inside the prompt. Lucia would supply her own prompt and recipient.